The preserved-thinking check in the Claude API compares each replayed `thinking` block with the conversation sent alongside it: the top-level `system` prompt, the set of `tools` and every message before the block. It applies to models with preserved thinking, including Claude Fable 5.2 and Claude Haiku 5.5. When a block no longer matches and the API enforces the check, the default outcome is a 400 error, so the request fails.